A regional sales lead, Aisha, wants products placed in order by revenue inside each category, with every row kept and a position number beside it. A colleague wants each user's records numbered from newest to oldest.

Ranking window functions produce those numbers. The `sql-queries` skill in Anthropic's data plugin lists three, `ROW_NUMBER()`, `RANK()` and `DENSE_RANK()`, each written with an `OVER` clause:

```sql
ROW_NUMBER() OVER (PARTITION BY user_id ORDER BY created_at DESC)
RANK() OVER (PARTITION BY category ORDER BY revenue DESC)
DENSE_RANK() OVER (ORDER BY score DESC)
```

Inside `OVER`, `PARTITION BY` names the group within which numbering happens, and `ORDER BY ... DESC` puts the highest or latest value first. Aisha's request matches the `RANK()` line, and her colleague's matches the `ROW_NUMBER()` line. The `DENSE_RANK()` example has no partition, so it ranks all rows by score.